# Client-side refusal fallback: what the middleware does

A Claude response can end with `stop_reason: "refusal"`, which means the model declined the request. The Claude SDKs offer a beta middleware that catches this outcome inside the client and sends the request again, working through a developer-supplied fallback list in order. The category of the refusal makes no difference. A refusal is also the only trigger: when the first request fails with an error, that error reaches the calling code as it would without the middleware.

The middleware acts on Create a Message calls made through the SDK's beta namespace, streaming or not, and lets every other call through untouched. Two PHP clients, the ones for Amazon Bedrock (`bedrock-mantle`) and Microsoft Foundry, lack a beta namespace, so applications that use them need a hand-written retry.

The fallback list has no default. Its entries share the shape of an entry in the `fallbacks` request parameter, and it can be any length. An empty list disables the middleware. An entry may name any model, but a model that isn't one of the permitted fallback models is billed at its normal price and earns no credit.

Client-side fallback is in beta on every platform that supports it: the Claude API, Amazon Bedrock, Amazon Bedrock (bedrock-runtime), Claude Platform on AWS, Claude Models on Google Cloud (both Anthropic managed and Google managed), and Microsoft Foundry.

The supported models are:

- Fable: `claude-fable-5-2`, `claude-fable-5-1`, `claude-fable-5`
- Mythos: `claude-mythos-5-2`, `claude-mythos-5-1`, `claude-mythos-5`
- Opus: `claude-opus-5-6`, `claude-opus-5-5`, `claude-opus-5`
- Sonnet: `claude-sonnet-5-6`, `claude-sonnet-5-5`
- Haiku: `claude-haiku-5-5`